`next_page` is an optional string in the response of List Session Threads (`GET /anthropic/v1/sessions/{session_id}/threads`), part of the Claude API's beta Managed Agents API on Amazon Bedrock. It holds an opaque cursor for the next page of threads and matches this pattern:

```
^page_[A-Za-z0-9_-]+$
```

The field is omitted when there are no more results. When it is present, the caller sends its value in the `page` query parameter of the following request to fetch more threads.